**Why to review a Claude Code plugin first**

Code that a Claude Code plugin executes can have the same privileges as your own user account, which is the reason to look a plugin over ahead of installation. The warning applies no matter where the plugin was listed. It holds for a third-party marketplace such as a coworker's catalog, for one with an Anthropic community name like `claude-community`, and equally for an official one like `claude-plugins-official`.